Before comparing models for an invoice-reading service, finance analyst Mei looks at earlier results and sees that all the strong ones got nearly everything right. A colleague's test has the opposite trouble: every model got nothing right. Both want to know whether their comparisons are worth running.

The "Difficulty headroom" check in the eval-audit-and-sweep skill's audit checklist, from Anthropic's cwc-workshops repository, looks at the score spread when results exist. If every strong model already scores ~95%+, the eval cannot discriminate at the top, and a sweep (a run of the eval across models and inference parameters) will differentiate mainly on cost. That is still useful, but the checklist says it is worth stating in advance. If every model scores ~0%, the eval reveals nothing about relative capability, and more often than not it has a task or grader bug.